A property manager has a lease agreement saved as a PDF. She needs to mark two clauses, complete the blank fields, and black out a line before passing the file along, and she would like to do this while talking the document over with Claude instead of switching between programs.

Nutrient PDF Editor fits this job. It is a plugin listed in the Claude marketplace, and its listing says it lets users view, annotate, highlight, fill forms in, redact and review PDFs directly from Claude. Redacting means removing or blacking out content, and annotating means adding marks such as highlights to a page. Her three tasks map to highlighting, form filling and redaction, all of which the plugin covers.

To get it, she opens the Nutrient PDF Editor page in the Claude marketplace and selects "Add to Claude".